Suppose you want one Claude conversation that ignores your saved context and leaves memory untouched, yet you'd still like to reopen it from your history afterward. An incognito chat doesn't fit, because it is never saved to chat history. Start a new chat with "Memory" turned off in the "+" menu instead, on the web, Claude Desktop or the latest Claude Mobile. Account memory remains on for everything else. Inside that chat there is no memory use, no past-chat search and no saving to memory, although searches run from other conversations can still find it.